**A `tool.check` hook for `mcp__github__` tools**

This JavaScript `tool.check` hook in a Claude Code mod matches tools whose names begin with `mcp__github__`. Read-only calls and calls that were already denied keep the decision from `next(e)`, and every other matching call gets `ask`. The `e.isReadOnly` field it tests requires Claude Code v2.1.304 or later.

```javascript
on('tool.check', { tool: /^mcp__github__/ }, async ($, e, next) => {
  const decided = await next(e)
  if (e.isReadOnly || decided.decision === 'deny') return decided
  return { decision: 'ask', reason: 'This tool can change the GitHub repository' }
})
```